**Question:** Support reports customers using Claude Console labels, and engineering logs API values. How do they line up for Claude Platform OAuth linked billing (beta)?

**Answer:** Each Console label matches one value of `connection_status.type`, returned by `GET /v1/user_profiles/{id}`:

| Console | API | Meaning |
| --- | --- | --- |
| **Linked** | `connected` | A connection to your app is active |
| **Unlinked** | `disconnected` | The profile was linked, and its connections have ended |
| **Not linked** | `not_connected` | The profile has never been linked to your app |

Check your support team's roles too. Only members with the Admin role see these statuses in the Console, and the same restriction applies to **Unlink**.